A support engineer hears that a new "invite attendees" button in her company's Zoom app does nothing when clicked. For some customers it still does nothing after the developers say they added the missing permission.

The zoom-apps-sdk skill in the partner-built Zoom plugin (in Anthropic's knowledge-work-plugins repository) covers both stages. Zoom Apps SDK capabilities, the APIs an app uses, need matching OAuth scopes. When a scope is missing, the capability fails silently or throws an error, so a dead button with no message fits. Scopes are added in Zoom Marketplace by opening the app, going to the Scopes tab and adding the required ones.

Adding the scope is only the first part. The skill says users must re-authorize if new scopes are added, so she asks the affected customers to authorize the app again.